An IT administrator at a customer-support outsourcing firm looks after offices in Warsaw, Bucharest and Prague, plus home-based agents in Kyiv and Chișinău. Management wants agents to use an AI assistant for polishing replies, and she must report which sites are in countries it serves before anyone schedules training.

For Claude, all five qualify: Poland, Romania, Czechia, Ukraine and Moldova are supported locations. The Central and Eastern European countries where Claude can be accessed are Bulgaria, Czechia (Czech Republic), Hungary, Moldova, Poland, Romania, Slovakia and Ukraine, which also covers a possible expansion to Sofia, Budapest or Bratislava. In her report she can cite the Claude Help Center article "Where can I access Claude?", where the Prague office's country is written as "Czechia (Czech Republic)".